Seven audiences, ranging from sales and sales engineers, founders and consultants to agencies, educators, real estate professionals and creators, are singled out in one Claude marketplace listing, each with its own sample tasks. The listing is for Send, the plugin that lets HTML made in Claude be shared as a link.